`:streamRawPredict` ends the Agent Platform endpoint URL for streaming requests to Claude Models on Google Cloud (Google managed), the Claude offering operated by Google. It takes the place of `:rawPredict`, which is the ending for requests that do not stream. The two suffixes are alternatives, so a given request URL finishes with one or the other.